**"Summarizing web page content with Claude Haiku" (Claude Cookbook recipe)**

"Summarizing web page content with Claude Haiku" is a Claude Cookbook recipe, published on March 13, 2024, that turns a web page's URL into a summary. It is written in Python and has three steps. First, your own code fetches the page at the URL. Second, the page content is placed into a prompt that asks for a summary. Third, that prompt goes to Claude Haiku (model ID `claude-haiku-5-5`) through the Claude API, which generates the summary. The recipe's worked example is the Wikipedia article on the 96th Academy Awards.